**Walk me through `safe_replace`**

*Porting a Python handler for Claude's text editor tool and want to understand the sample replacement function before I touch it.*

It counts first and writes only on a single match:

```python
def safe_replace(file_path, old_text, new_text):
    """Replace text only if there's exactly one match."""
    with open(file_path, "r", encoding="utf-8") as f:
        content = f.read()

    count = content.count(old_text)
    if count == 0:
        return "Error: No match found"
    elif count > 1:
        return f"Error: Found {count} matches"
    else:
        new_content = content.replace(old_text, new_text)
        # Write ? for invalid Unicode, since an error here would leave the file empty
        with open(file_path, "w", encoding="utf-8", errors="replace") as f:
            f.write(new_content)
        return "Successfully replaced text"
```

The read uses `encoding="utf-8"`. A `count` of 0 yields "Error: No match found", and anything above 1 yields the message containing the count; neither branch writes. At exactly 1, the `str_replace` edit is applied, the write adds `errors="replace"`, and the function returns "Successfully replaced text".